Yuki's Rust project builds on her laptop but fails in the slim container image that her CI uses, right after she added the library for calling Claude. The image has an older toolchain and hardly any system packages.

She should compare the image with what the Anthropic SDK for Rust (the `anthropic` crate, in public beta) requires. There are three items. The toolchain must be Rust 1.94.1 or later. A C compiler must be present for the default TLS library. A tokio runtime is needed for the default HTTP client. For the CI image, that means updating Rust and installing a C compiler. The third item concerns her program, which can run its async entry point on tokio like this:

```rust
#[tokio::main]
async fn main() -> anthropic::Result<()> {
    Ok(())
}
```